# The Claude Agent SDK Workshop: Two Parts, No Coding

The anthropics/agent-sdk-workshop repository holds hands-on teaching materials for the Claude Agent SDK in Python (claude-agent-sdk-python). It has two parts, a guided demo in `01-guided-demo/` and a set of breakouts in `02-breakouts/`.

**The guided demo.** Attendees work with a single agent that has three boolean toggles, each an on/off switch for a capability. They flip one switch, re-run the agent and look at what changed. The task never changes: all four stages use a company briefing, so the same question receives a better answer each time. The demo teaches the SDK primitives, the basic building blocks of an agent, by showing their effect.

**The breakouts.** Here attendees pick a use case and assemble an agent for it from libraries of tools and sub-agents that are already built. The lessons are composition, meaning how parts combine into an agent, and prompt engineering.

**The audience.** Both parts are written for technical leaders at the VP or Director level. These attendees know LLMs and are comfortable in a terminal, but they may not have written production code recently. For that reason nobody writes code during the session. Attendees read the `@tool` decorators and `AgentDefinition` objects in the repository's code without authoring any. Their decisions are which toggle to flip, which tool category to select and what prompt to write. The working loop is flip, run and observe rather than write and debug.